28Stone Consulting is a Select-tier service partner on the Claude Marketplace. Founded in 2011, it builds custom software for capital markets and financial services. Its projects span electronic and hybrid trading platforms as well as the modernization and migration of legacy systems, and it serves sell-side firms, buy-side firms, market venues and brokers.